Rashid maintains a logistics company's web dashboard with years of accumulated stylesheets. It breaks on tablets in several places, and pasting files one by one into a chat window isn't practical.

Anthropic's article "Build responsive web layouts" (October 10, 2025) presents Claude Code for this kind of job. It describes Claude Code as a command-line tool that analyzes existing stylesheets across a codebase, identifies viewport-specific issues (problems that appear at particular screen sizes) and implements fixes directly in the files. According to the article, it is built for refactoring responsive layouts in large codebases, and it requires npm installation and API access. The article gives this installation command:

```
npm install -g @anthropic-ai/claude-code
```

Rashid would then launch it in his project:

```
claude
```